**A simple MCP server with a list that rarely changes**

Consider a small Model Context Protocol server whose tools almost never change. When notifications are the only route to keeping clients current, that server still has to build notification subscription and delivery, and its clients have to build their side as well. This cost, out of proportion for stable feature lists, is among the problems that motivated a time-to-live on list results. The proposal that addresses it is SEP-2549, created on 2026-04-09, which defines the `ttlMs` field.